**Finding one agent by name in a shell script**

A script needs the full record of an agent whose name contains "Coding". Searching indented JSON with `grep` would match a fragment of the object. The `ant` CLI auto-paginates Claude API list endpoints and can print each item as a single JSON line, so a match is an entire item:

```bash
ant beta:agents list --format jsonl | grep "Coding"
```

Agents are a beta resource, hence the `beta:` prefix. `head` benefits in the same way. The option responsible is `--format jsonl`.